An operations engineer named Tomás runs agents in containers that get wiped on every redeploy. His workaround is a script that copies conversation files out of `~/.claude/projects/` before shutdown, and it sometimes misses them.

That directory is where the Claude Agent SDK writes JSONL session transcripts by default. A `SessionStore` adapter mirrors those transcripts to a backend of his choosing while the query runs, and an external store survives restarts and redeploys. Attaching one takes a single option. In TypeScript, it is `sessionStore` in the options passed to `query()`:

```typescript
for await (const message of query({
  prompt: "Hello!",
  options: { sessionStore: store },
})) {
  // ...
}
```

In Python, it is `session_store` on `ClaudeAgentOptions`:

```python
async def main():
    async for message in query(
        prompt="Hello!",
        options=ClaudeAgentOptions(session_store=store),
    ):
        ...
```

Here `store` is any `SessionStore` object, either his own adapter or the `InMemorySessionStore` that the SDK ships for development and testing.